**Q: Could someone show a minimal Python example of uploading a new plugin version with release notes? I can't tell where the plugin ID goes.**

With the Anthropic Python SDK, the plugin ID is the first positional argument to `client.organization.plugins.versions.create`. Open the `.zip` in binary mode and put the file object in the `files` list:

```python
client = anthropic.Anthropic()

with open("dist/sales-toolkit.zip", "rb") as archive:
    version = client.organization.plugins.versions.create(
        "plugin_01Hq3vX8kZcN2mB7pR4tY9wL",
        files=[archive],
        release_notes="Adds the call-prep command.",
    )

print(version.id, version.manifest_version)
```

The call returns the new version, with `id` and `manifest_version` available as attributes. This is part of the Plugins API for Claude Enterprise organizations. It needs an Enterprise Admin API key with the `write:plugins` scope and an organization-owned plugin in a `manual` marketplace.